**Q: I've been reading up on the OpenLens plugin for Claude, and I believe it has tools for checking on runs and audits too, plus some way to look through its docs. Have I got that right?**

Yes. OpenLens, which measures how a brand appears in AI-generated answers, lists those tools on its Claude marketplace page. The run tools are `get_run_status`, `cancel_run`, `get_readiness_run`, and `get_ai_index_coverage_run`. Content audits have two tools, `get_content_audit_status` and `get_content_audit_results`. The schedule tool is `get_schedule`, and the tool for searching docs is `docs_search`. Of the seven run, audit, and schedule tools, `cancel_run` is the only one whose name does not start with `get_`.